**Does `allowed-tools` work on skills that come down from claude.ai, or only on ones I write locally?**

It works on synced skills too. When Claude Code downloads a skill enabled for your claude.ai account, that skill's `allowed-tools` frontmatter field (part of the YAML block at the top of `SKILL.md`) takes effect in terminal, VS Code, and Agent SDK sessions running on your machine.

One exception can explain why it seems to have no effect at work: if your organization has turned on the `allowManagedPermissionRulesOnly` setting, the synced skill's `allowed-tools` field doesn't apply. When the field appears to be ignored, ask your administrator whether that setting is on.